**Q: I came across a file called 09-meta-framework.md in Anthropic's knowledge-work-plugins repo. What is it for?**

It is Skill 9, titled "Meta-Framework - Complete Problem Selection Workflow," one of the reference files of the scientific-problem-selection skill. That skill ships in the Bio-Research plugin of the anthropics/knowledge-work-plugins repository on GitHub, and the file sits at `bio-research/skills/scientific-problem-selection/references/09-meta-framework.md`.

Skill 9 is a meta-skill, meaning that it orchestrates the other skills: it guides a researcher through Skills 1-8 in a systematic, iterative way. It is intended for cases where someone needs comprehensive support from ideation through execution planning, with literature searches integrated into the process and coherent documentation produced along the way.